Anglers ask a tackle shop's assistant about season dates and catch limits. It should draw search results from several state wildlife agencies, but it only ever has to open pages on one agency's site. The developer restricted one of its web tools and assumed that the other would follow.

Claude Managed Agents (beta) recommends an allowlist on each web tool, in that tool's own `allowed_domains` setting, and the two lists are chosen differently. On `web_search`, list the sites you want results from, which for this shop is the set of wildlife agencies. On `web_fetch`, list only the sites the agent needs, which is the single agency whose pages it opens.

A firewall can't substitute for these lists when the sandbox is self-hosted. Both web tools run on Anthropic's servers, so your firewall does not limit them.